**Worked Example: A Launch Team Adds Its First Agent**

Priya leads a product launch and wants an AI agent on the team. She follows the checklist from Claude Academy's course on building effective human-agent teams.

**Choosing the group.** Her department is large, so she does not invite everyone. The recommended starting point is three to five people, one agent and one collaboration space, with a project to finish together. She picks four colleagues who already trust one another, because high-trust teams work best for initial experimentation. The launch is their shared project.

**Configuring the agent.** The agent has to work with all four people, which makes it a multiplayer agent. Such an agent can be set up in many ways, most commonly with Claude Tag or the Claude Managed Agents API. Priya's team goes with Claude Tag.

**Writing the roster.** A roster lists every recurring job on the team and names one owner for each, with agents included alongside people. Priya asks the agent to propose the list from what it can read. The team then makes the decisions, since the agent proposes and people decide:

| Recurring job | Owner |
|---|---|
| Launch schedule updates | Priya |
| Customer announcement drafts | Marco |
| Feedback summary | Lena |
| Demo preparation | Tom |
| Morning briefing | The agent |

**Assigning the first job.** The agent's proposal listed several jobs it might take, but the team gives it only one visible job at first: a morning briefing shared to the entire team, which is a great task to start with. For the first few days Lena reviews each briefing and gives the agent feedback on how effective it was.